Handing work to a subagent is not a way around reviewing Claude's plan first in the Claude Agent SDK. Even if the subagent's `AgentDefinition` says `permissionMode: "acceptEdits"`, a main session running in plan mode keeps that subagent in plan mode too. The same holds for four main-session permission modes in all, `plan`, `acceptEdits`, `auto`, and `bypassPermissions`, each of which passes down to subagents through subagent inheritance.